When the Claude API clears tool results from a long agent conversation, it starts with the oldest tool interactions and leaves the newest intact. By default, 3 tool uses are preserved, each as a pair of the tool call and its result. An agent that needs more or fewer recent pairs can change that count with the `keep` option of tool result clearing (`clear_tool_uses_20250919`). The strategy belongs to context editing, which is in beta and requires the `context-management-2025-06-27` header. Written out in Python, the default is:

```python
{"type": "clear_tool_uses_20250919", "keep": {"type": "tool_uses", "value": 3}}
```